**Why does my chat UI repeat text after resuming a stream?**

*So I got Resumable Messages working on the Claude API, which is great, but users see the last few words twice whenever a response resumes. What's happening?*

The resuming request's stream restarts the incomplete block from its beginning. In the Resumable Messages beta, the `replayed` field on `content_block_delta` separates old output from new:

```sse
event: content_block_delta
data: {"type": "content_block_delta", "index": 0, "replayed": true, "delta": {"type": "text_delta", "text": "An ind"}}

event: content_block_delta
data: {"type": "content_block_delta", "index": 0, "replayed": false, "delta": {"type": "text_delta", "text": "ex speeds up"}}
```

`true` means the paused response returned that output before, and `false` means it's new. Have your display skip a replayed delta if it has shown that output already. Keep it when building the block itself.